Fable 5.2, Opus 5.6, Sonnet 5.6 and Haiku 5.5 are four Claude models with the same 1M-token context window and 128K max output. Input/output price per million tokens and comparative latency set them apart:

- Claude Fable 5.2: $8 / $40, Moderate
- Claude Opus 5.6: $4 / $20, Moderate
- Claude Sonnet 5.6: $2 / $10, Fast
- Claude Haiku 5.5: from $0.10 / $0.50, Fastest

The ratings are relative. Actual latency depends on prompt length, output length and thinking effort.